`Setup` is a Claude Code hook event that fires only with `--init-only`, `-p --init`, or `-p --maintenance`, so a plugin can't count on it alone to install a dependency. The practical approach checks at first use and installs when the dependency is missing, for instance through a hook or skill that tests for `${CLAUDE_PLUGIN_DATA}/node_modules` and runs `npm install` when that directory is absent. Plugins distributed through a marketplace may be able to skip this, because Claude Code automatically installs eligible Node.js package dependencies when it caches the plugin.